Every item Claude records from a finished sales call comes backed by a quote or a timestamp. Objections, product feedback, feature requests and the type of meeting are captured this way, as are commitments, which carry their owners and dates. A follow-up meeting is noted if one was booked, and an attendee's role appears only where the call's transcript, recording or notes make it evident. The Common Room plugin's call-prep skill sets these extraction rules for logging a call.